Settings that Claude suggests for a Claude Code cloud environment get saved when you accept them, and that approval happens on a card Claude shows with its proposal. Read what the card contains first. A setup script deserves attention because it executes as root. Look for credentials as well: a key, token, or password you want kept away from the commands Claude runs is a reason to decline the card rather than accept it.